**`{ once: true }` and `signal.throwIfAborted()`**

`{ once: true }` is the option with which abort listeners are added under the CLAUDE.md of anthropic-sdk-typescript, but it is not enough by itself. `once` only removes a listener if the signal actually aborts, so the listener must also be removed when the work finishes. The document has a separate rule for reacting to an abort. Only an async generator returns quietly, while an async function makes this call:

```ts
signal.throwIfAborted()
```